# The hook events of the TypeScript Agent SDK

A hook is a callback that an application attaches to an event in an agent session. The TypeScript Agent SDK names the available events in `HookEvent`, a union of string literals. The names are easier to learn when sorted by subject.

| Subject | Event names |
|---|---|
| Tool calls | `PreToolUse`, `PostToolUse`, `PostToolUseFailure`, `PostToolBatch` |
| Permissions | `PermissionRequest`, `PermissionDenied` |
| Session | `SessionStart`, `SessionEnd`, `Setup` |
| Prompts | `UserPromptSubmit`, `UserPromptExpansion` |
| Stopping | `Stop`, `StopFailure`, `Interrupt` |
| Messages | `Notification`, `MessageDisplay` |
| Compaction | `PreCompact`, `PostCompact` |
| Model changes | `PreModelSwitch`, `PostModelSwitch` |
| Subagents, teammates, tasks | `SubagentStart`, `SubagentStop`, `TeammateIdle`, `TaskCreated`, `TaskCompleted` |
| Elicitation | `Elicitation`, `ElicitationResult` |
| Configuration and workspace | `ConfigChange`, `InstructionsLoaded`, `DirectoryAdded`, `WorktreeCreate`, `WorktreeRemove`, `CwdChanged`, `FileChanged` |

Each event has a matching input type, and the naming is regular: add `HookInput` to the event name. `PreToolUse` is described by `PreToolUseHookInput`, `SessionStart` by `SessionStartHookInput`, and `WorktreeRemove` by `WorktreeRemoveHookInput`. Anyone who knows an event name can therefore write the name of its input type.

Two further types tie these inputs together. `HookInput` is the union of all of them, and it is the type that a hook callback receives as its first argument. `BaseHookInput` is the base that every one of them extends, so the fields declared there belong to the input of any event, from `PostToolUse` to `FileChanged`.